**Q: I edited an old turn on Claude Sonnet 5.5, resent the thinking blocks, and got no error. So my account isn't subject to the check?**

One success proves nothing about later requests. On Claude Fable 5.1, Claude Opus 5.5, Claude Sonnet 5.5 and Claude Haiku 5.5, when `prefix_mismatch_behavior` is unset, a request that fails the preserved-thinking check (replayed `thinking` blocks no longer matching `system`, `tools` and earlier `messages`) might or might not get a 400. You have two recommended routes: make the conversation append-only so nothing already sent changes, or set `prefix_mismatch_behavior`, which opts that request in to the check. If you do neither, write your Claude API code to handle both outcomes, the 400 and the response without an error.